# The Voltn Connector for Claude: An Overview

Voltn is a European platform for file sharing and collaboration, and its connector appears in the Claude marketplace. The listing says the connector gives Claude secure access to a person's Voltn space, meaning the files and folders that person works with on the platform. Through it, a user can search, read, organize and share documents by asking in natural language. The listing adds that this happens with each user's own permissions and a full audit trail.

Finding a document is often the first step. The connector offers three ways to look: by the name of the file, by its full text, or by meaning. Date filters can narrow a search, and the listing illustrates this with the request "the contracts updated last month".

Once documents are located, Claude can arrange them. The connector creates folders, renames files, moves them and copies them. It can also upload notes that Claude has written, so text produced in a conversation can be stored in Voltn. One operation is excluded: the listing states that the connector never deletes files or folders.

Sharing runs in two directions. For outgoing files, the connector creates share links with precise permissions, and the listing names four of them: preview only, download, password and expiration. It can also send files by email. For incoming files, it uses deposit links, which are links through which a user requests files from third parties.